**Q: How do I disable streaming in self-hosted Claude Managed Agents? Is it one flag?**

A single setting switches it off, but the full procedure has three steps:

1. Raise the read timeouts on your model gateway, the service that carries the server's model calls, and on its proxies. They should match `limits.model_call_timeout`, which defaults to 20 minutes.
2. If the server uses a provider other than `gateway`, remove any settings that `gateway` doesn't accept, then switch to the `gateway` provider. `inference.model_fallback` is one such setting, and the server won't start if those settings remain.
3. Set `inference.gateway.streaming` to `false` and apply the change.

A server that already runs on the `gateway` provider skips the second step.